Response-handling code shared across several Fable and Mythos versions should expect that a request can end in a refusal. Only Claude Mythos 5, which ran without safety classifiers, never ends that way. Its successor, Claude Mythos 5.1, has safeguards tied to the organization's access program, and Claude Fable 5, Claude Fable 5.1 and Claude Fable 5.2 can also refuse. On the Claude API, the signal to check for is `stop_reason: "refusal"`.